`output-300k-2026-03-24` is a beta header that works with the Message Batches API. With it, Claude Sonnet 5.5 can produce up to 300k output tokens, compared with its 128K limit on the synchronous Messages API. Eight other models reach the same 300k batch output with this header: Claude Opus 5.5, Claude Opus 5, Claude Sonnet 5, Claude Haiku 5.5, Claude Opus 4.8, Claude Opus 4.7, Claude Opus 4.6, and Claude Sonnet 4.6.